A batch action, for the computer use and browser use client toolsets in the Claude Messages API, is a group of member tool calls that Claude makes within one turn. The application executes them in order. Results for member calls echo `toolset_name`, the field that reads `computer` or `browser` on the call, and results for other tools don't include it.